Every pod behind a bicycle-rental company's fleet-status server has been confirmed, with the tunnel client's `doctor` command, to reach Anthropic through the company's HTTP forward proxy. The platform engineer now wants the cluster's outbound rules to match, and needs the exact edits.

For a running MCP tunnel stack in Claude Enterprise, installed with Helm, whose forward proxy was added under `mcpServers` in the chart's egress policy, three steps finish the job:

1. In `values.yaml`, give `networkPolicy.egress.anthropic` the forward proxy's IP ranges and port.
2. Remove only the forward proxy from `networkPolicy.egress.mcpServers`.
3. Apply the change to the running tunnel stack.

Together these steps remove the pods' direct route to Anthropic. That is why each pod has to be confirmed first: a tunnel client without the forward proxy's address connects directly, and it loses its connection once the egress policy closes that route.